Dmitri builds the control-room display for a remote panel show. The producer wants indicators beside each guest for camera, sound, active audio and screen sharing. In the Zoom Video SDK for Linux, four callbacks of the C++ event interface `IZoomVideoSDKDelegate` cover these, as listed in the API reference of the partner-built Zoom plugin (anthropics/knowledge-work-plugins):

```cpp
virtual void onUserVideoStatusChanged(IZoomVideoSDKVideoHelper* pVideoHelper,
                                     IVideoSDKVector<IZoomVideoSDKUser*>* userList) = 0;
virtual void onUserAudioStatusChanged(IZoomVideoSDKAudioHelper* pAudioHelper,
                                     IVideoSDKVector<IZoomVideoSDKUser*>* userList) = 0;
virtual void onUserActiveAudioChanged(IZoomVideoSDKAudioHelper* pAudioHelper,
                                     IVideoSDKVector<IZoomVideoSDKUser*>* list) = 0;
virtual void onUserShareStatusChanged(IZoomVideoSDKShareHelper* pShareHelper,
                                     IZoomVideoSDKUser* pUser,
                                     IZoomVideoSDKShareAction* pShareAction) = 0;
```

The video callback comes with the helper for video and camera controls, and both audio callbacks come with the helper for audio controls. All three pass a list of users. The share callback differs, so Dmitri handles it separately: it passes the screen sharing helper, a single user and an `IZoomVideoSDKShareAction*`.